Each time a homeowner submits a roof survey, a solar installer's webhook handler makes two calls: one to set up the agent run and one to tell it what to do. The developer would prefer one. In Claude Managed Agents (beta), the optional `initial_events` array on session creation carries events to send right away. It holds at most 50 events, processed in order. A non-empty list starts the agent loop within the create call, and the session is created in `running` status with no further request. In Python:

```python
seeded_session = client.beta.sessions.create(
    agent=agent.id,
    environment_id=environment.id,
    initial_events=[
        {
            "type": "user.message",
            "content": [{"type": "text", "text": "Draft a panel layout summary."}],
        },
    ],
)
```

An empty array counts the same as omitting the field, so in that case work waits for a user event sent afterward.